**Is Claude's reply the only kind of message from the Claude Agent SDK?**

I'm looping over `query()` in TypeScript and printing everything, expecting only Claude's words. I get other objects too. What are they?

**Answer:** Claude's replies are just one kind. The Claude Agent SDK's Hello World example describes three message types, told apart by `message.type`:

- `system` covers system-level messages and prompts.
- `assistant` carries Claude's responses, and this is where the actual message content lives.
- `result` holds tool execution results.

If you only want what Claude wrote, filter inside your loop:

```typescript
for await (const message of q) {
  if (message.type === 'assistant' && message.message) {
    // Handle Claude's response
  }
}
```

Here `q` is the async iterable that `query()` returned.